**A self-hosted runner exits right after starting, again and again**

When a runner in a Claude Code self-hosted environment (public beta, Team and Enterprise plans) has quit just after launch several times running, diagnose it before the next restart. A runner is the process you deploy to execute cloud sessions. Look at what its service environment can reach, verify the environment secret, and open the environment's Activity tab. The stated reason for the exit is in the final output line that contains `[runner:fatal]` or begins with `error:`. If you want to be walked through the diagnosis on the runner host, run the doctor subcommand.